**`AppData\Local\Claude-3p` survives the package replacement**

`C:\Users\<user>\AppData\Local\Claude-3p` keeps the conversations and settings of Claude Desktop on third-party (3P) outside `Claude_pzs8sxrjxfjjc`, the package folder that Windows can delete. Replacing the standard package with a same-version offline package can therefore go on when the Windows build is 22000 or later, every profile can be inspected, and no user has a `Claude-3p` folder under `Claude_pzs8sxrjxfjjc\LocalCache\Local` or `Claude_pzs8sxrjxfjjc\LocalCache\Roaming`. Data from Claude Desktop used outside 3P may still be in `Claude_pzs8sxrjxfjjc`, and the backup step covers its `LocalCache` folder.